**Q: How many tools in the Schwab Advisor Services connector for Claude, and is there a naming pattern?**

Its listing shows 24 tools, and every name begins with the prefix `schwab-as-`. After the prefix, the names fall into three groups. Nine are get tools, such as `schwab-as-get-balances-detail` and `schwab-as-get-transaction-detail`. Fourteen are list tools, such as `schwab-as-list-accounts` and `schwab-as-list-alerts`. The remaining tool, `schwab-as-diagnostic-ping`, is the only one whose name uses neither verb. The connector as a whole gives read-only access to information available through Schwab Advisor Center and respects the user data access permissions set by the advisor's firm.